A developer building a migration helper for an online bike shop's product catalog wants the agent to be able to stop and ask before a tool call proceeds. His draft request has a bare string, `"permission_policy": "auto"`, which is the wrong shape.

In Claude Managed Agents (beta, header `anthropic-beta: managed-agents-2026-04-01`), the permission policy is an object with a `type` field. It sits inside `default_config`, the default settings of the built-in `agent_toolset_20260401` entry in the agent's `tools` array:

```json
{
  "type": "agent_toolset_20260401",
  "default_config": { "permission_policy": { "type": "auto" } },
  "configs": [
    { "name": "web_fetch", "enabled": false },
    { "name": "web_search", "enabled": false }
  ]
}
```

With `auto`, a tool call can pause and wait for his approval, so his code must be ready to respond. If nobody is watching the run, the answer to give is `deny`; he should never reply `allow` to every paused call. The entry belongs in `POST https://api.anthropic.com/v1/agents`.